The connectors of the `ip-legal` plugin in Anthropic's claude-for-legal repository change what its skills can do. With patent research connected, the freedom-to-operate (FTO) and prior-art skills pull references automatically instead of relying on lists the user supplies. With a case-law tool connected, the clearance and infringement-triage skills verify precedent and check whether a cited case is still good law. With Google Drive or Slack connected, portfolio exports, cease-and-desist templates and enforcement-log updates route through the channel the user designated.